**The three parties in MCP authorization**

MCP authorization in the Model Context Protocol (version 2026-07-28, HTTP-based transports) involves three parties. The MCP server is an OAuth resource server: it validates access tokens and doesn't issue them in this role. The MCP client is an OAuth client acting on behalf of a user. The authorization server authenticates the user and issues tokens for the MCP server; it can be a separate service or be hosted together with the MCP server.